The `/pre-meeting` skill in Anthropic's Claude for Financial Advisors plugin defines agreement to a save in the portfolio analytics platform as the advisor's own words in the current conversation. Four forms count: a yes to the save request, picking the option to save a new portfolio, agreement given the same way earlier in `/portfolio-rebalance-review` (accepting its current-against-proposed comparison included), or an unprompted statement like "save whatever Advisor Center needs". A yes with a condition Claude can meet, such as a proxy or exclusion, is agreement with that condition. A yes that depends on something Claude can't do, such as deleting the portfolio afterwards, is not.